**Code review: reading structured output in a Python Claude Agent SDK script**

The change asks an agent for a count in JSON. The author's note proposes saving the input of the first `StructuredOutput` `tool_use` block, the tool call an agent makes to return its answer when `output_format` is set, so that data is available sooner. The submitted loop:

```python
async for message in query(
    prompt="Count the TODO comments in this codebase",
    options=ClaudeAgentOptions(
        output_format={"type": "json_schema", "schema": count_schema}
    ),
):
    if isinstance(message, ResultMessage):
        print(message.structured_output["total_count"])
```

**Comment 1: drop the `tool_use` shortcut.** That block holds whatever the agent attempted. When an attempt breaks the schema, its `tool_result` comes back with `is_error: true` and the agent calls the tool again, so a stream may contain several calls and the first may be a rejected one. Validated data belongs to `structured_output` on the result message.

**Comment 2: the guard is incomplete.** Being a `ResultMessage` is one of three conditions. The code must also check `not message.is_error` and that `message.structured_output` is present.

**Comment 3: there is no exception handling.** After a single-shot `query()` yields an error result such as `error_max_structured_output_retries`, it raises in Python (and throws in TypeScript). Wrap the loop in `try`/`except`.

Suggested version:

```python
import asyncio
from claude_agent_sdk import query, ClaudeAgentOptions, ResultMessage

count_schema = {
    "type": "object",
    "properties": {"total_count": {"type": "number"}},
    "required": ["total_count"],
}


async def main():
    try:
        async for message in query(
            prompt="Count the TODO comments in this codebase",
            options=ClaudeAgentOptions(
                output_format={"type": "json_schema", "schema": count_schema}
            ),
        ):
            if (
                isinstance(message, ResultMessage)
                and not message.is_error
                and message.structured_output
            ):
                print(message.structured_output["total_count"])
    except Exception as error:
        print(f"Session ended with an error: {error}")


asyncio.run(main())
```